**My MCP server is a process on my laptop. Can I point `mcp_servers` at it?**

*I launch it over stdio, and I thought the Claude API's `mcp_servers` parameter was how all Model Context Protocol (MCP) servers get hooked up. I'm writing TypeScript.*

That parameter is meant for a different setup. `mcp_servers` lets Claude connect directly to remote MCP servers, and it fits when the server is accessible by URL and tools are all you need from it.

A local server launched over stdio calls for the Anthropic TypeScript SDK's MCP helpers, imported from `@anthropic-ai/sdk/helpers/beta/mcp`. They convert MCP types into Claude API types. The helpers are also the choice when you need MCP prompts, MCP resources, or more control over the connection.